An office manager, Gareth, built a bundle of agent instructions for handling paperwork and summed it up in three words: "Helps with PDFs." A coworker reading it cannot tell whether it edits, converts, signs or prints, or when anyone should reach for it.

In the Agent Skills format, that line is the `description` field of `SKILL.md`, and Gareth's version is a poor one. It names no concrete action and no trigger. A good description is specific about both:

```yaml
description: Extracts text and tables from PDF files, fills PDF forms, and merges multiple PDFs. Use when working with PDF documents or when the user mentions PDFs, forms, or document extraction.
```

This version lists three functions: extracting, filling forms and merging. It then says when the skill applies, with keywords such as forms and document extraction that help agents identify relevant tasks.